An AI collaborator can be onboarded at the beginning of a project by receiving one document that holds the person's values, constraints and context. Because the document is reusable, it is written once and supplied again whenever new work begins. Claude Academy's "AI Fluency for builders" course calls this document a builder brief, has learners create it in lesson 1, and draws on it in later exercises across the course.